# Code Review: Adopting Latency Pressure for a Research Team of Claude Agents

**Change under review.** A colleague adapted the Claude Cookbook notebook "Multi-agent teams under latency pressure and budgets" (September 18, 2026, Python, default model `claude-fable-5-1`) and proposes enabling latency pressure after this test:

```python
result = await run_team(QUESTION, latency_pressure=True)
print(result["seconds"])
```

**Approved: the structure.** The change leaves `TeamClock`, `clock_line`, `stamp_elapsed` and `TIME_MATTERS` in place and edits only the intended swap points: `TASK_TOOLS`, `make_task_handlers`, the two system prompts and the question. The lead and its helpers still share one clock that each agent sees before every turn. Either a single pressure sentence or a budget on the clock line then alters how the team paces itself.

**Approved: the choice of pressure.** Nobody named a target time, and earlier results are simply better. Latency pressure fits that case, and it needs no tuning.

**Change requested: one run is not a measurement.** Run each arm (no clock, pressure, budget) several times on this task and compare wall-clock times.

**Change requested: the test discards the answer.** The notebook's authors found the quality effect of pressure to be small in their experience, but the notebook does not measure it. Confirm that the faster arm's answers remain good enough before acting on it. For the pressure arm:

```python
for _ in range(5):
    result = await run_team(QUESTION, latency_pressure=True)
    print(result["seconds"], result["answer"])
```

**Note on models.** If `COOKBOOK_MODEL` changes, repeat the comparison. The approach has not been fully tested on Claude Opus 5 and earlier models.